The routing table in `/commercial-legal:review`, part of Anthropic's Commercial Counsel plugin, maps document titles to review skills. A title containing Non-Disclosure, NDA or Confidentiality Agreement goes to nda-review, but only when that document is the main agreement. Titles containing Master Services Agreement, Professional Services, Statement of Work or Consulting Agreement are assigned to vendor-agreement-review.